A resolved `prompts/get` result, which returns the content of one prompt template, is illustrated in Model Context Protocol (MCP) specification version 2026-07-28 with three fields: `resultType` set to `"complete"`, a `description`, and a `messages` array. Every message in the array has a `role` and a `content` object.

```json
{
  "jsonrpc": "2.0",
  "id": 2,
  "result": {
    "resultType": "complete",
    "description": "Code review prompt",
    "messages": [
      {
        "role": "user",
        "content": {
          "type": "text",
          "text": "Please review this Python code:\ndef hello():\n    print('world')"
        }
      }
    ]
  }
}
```